**Q: Our self-hosted Claude Managed Agents worker sits behind a firewall that blocks outbound traffic, yet the agent still pulled in web pages. How did it get out?**

That traffic never touched your network. The `web_search` and `web_fetch` tools run on Anthropic's servers in every environment type, including `self_hosted`, where your worker runs only the file and bash tools. A self-hosted environment therefore puts no limit on the hosts those two tools reach, and neither does an environment with `unrestricted` networking. Of the environment's networking choices, only `limited` constrains them, through its `allowed_hosts` list.

To control them regardless of environment, set `allowed_domains` or `blocked_domains` (one or the other per entry) on each tool's entry in the `configs` array of `agent_toolset_20260401`, or set `enabled: false` on a tool the job doesn't need.